A PHP online shop uses Claude in two places. The product page should give up at the first failure and show static text, while an overnight catalog rewrite should keep trying longer than usual.

The `maxRetries` request option in the Anthropic PHP SDK serves both needs. The SDK's default is up to two retries for certain errors, and this option changes or disables that. Set on the client, it becomes the default for all requests. Passed to a call, it applies to that request:

```php
use Anthropic\Messages\Model;
use Anthropic\RequestOptions;

// Default for all requests: no retries
$client = new Client(requestOptions: RequestOptions::with(maxRetries: 0));

// This request only
$result = $client->messages->create(
    maxTokens: 1024,
    messages: [['role' => 'user', 'content' => 'Rewrite this product description']],
    model: Model::CLAUDE_OPUS_5_6,
    requestOptions: RequestOptions::with(maxRetries: 5),
);
```

A value of `0` turns retries off, which suits the product page. The overnight job passes `5` on its own calls.